A backend developer asks Claude Code to pull the latest commits from the company's in-house Git server, and the request ends up at the corporate proxy. The administrator had already put that server on the list of permitted hosts.

A second edit was missing. The HIPAA settings example in the anthropics/claude-code repository restricts sandboxed commands to the hosts in `sandbox.network.allowedDomains`. As shipped, `settings-hipaa.json` fills that list with placeholder hosts, which the organization replaces with its Git host and its package registry.

For an internal host, the list alone is not enough. The host must also go into `NO_PROXY` and `no_proxy`, beside `localhost` and `127.0.0.1`; otherwise the sandbox forwards those requests to the corporate proxy. The administrator adds the Git server to both variables and does the same for the package registry if it is internal too.